When the soil-sensor gateway on a farm shuts down, an irrigation assistant built on Claude Fable 5.2 filters the sensor tool out of its request. The conversation then loses the reasoning behind the week's watering plan.

Claude Fable 5.2 has preserved thinking: the Claude API checks each replayed `thinking` block against the system prompt, `tools` and messages that produced it. Deleting a definition is an edit to that record, even when the tool's provider is gone.

Withdrawal works by announcement instead:

1. Leave the sensor tool's definition in the `tools` array, unchanged.
2. Append a `role: "system"` message holding a `tool_removal` block, with the beta `mid-conversation-tool-changes-2026-07-01`. It must follow a user message, such as a `tool_result` turn.
3. If the model still calls the sensor tool, return an ordinary "not available" error.